**Q: A session on our Claude Code self-hosted runner started, but one of its repos isn't there. What happened?**

On a runner with no `checkout` hook, the git host may have refused the runner's access check for a repository that the session only reads from. The runner skips it, logs a `[runner:warn] could not access context source` line naming the refusal, and starts on the remaining repositories.

With the runner's own git credentials, a skip can happen when the host says the repository wasn't found, git has no credentials for the host, or authentication fails. With `--use-anthropic-git-proxy`, it happens on `access denied by the git proxy`, and the log line says `blocked by the git proxy`. Before v2.1.274, these refusals failed the start. Self-hosted environments are in public beta on Team and Enterprise plans.